Nadia leads a tooling team whose configuration is all in JSON. While evaluating a Claude Code add-on for warning about unwanted behaviours, she asks whether she can write its rules in JSON too, and whether messages can be graded as errors, warnings or plain information.

The add-on is Anthropic's hookify plugin, and its README places both requests under future enhancements rather than current features. The list has five items:

- Severity levels, meaning error/warning/info distinctions
- A rule templates library
- An interactive pattern builder
- Hook testing utilities
- JSON format support, in addition to markdown

The README attaches no dates to these. For her evaluation, Nadia works with what hookify documents as available: rules written as markdown files with YAML frontmatter, and an `action` field that is either `warn`, the default, or `block`.